`BetaRefusalFallbackInterceptor` is the Claude Java SDK's client-side option for refusal fallbacks. It is meant for providers that lack server-side fallback support. The server-side route is the beta `fallbacks` parameter with the header `server-side-fallback-2026-07-01`. Refusal fallbacks are opt-in, and a refused request without them simply stops. A usage example is in the Java SDK repo at `anthropic-java-example/src/main/java/com/anthropic/example/FallbacksExample.java`.